**Two sign-in systems, one Claude parent organization**

Priya runs IT for a shipping firm whose staff use Claude on an Enterprise plan. Half the company signs in through Okta and half through Microsoft Entra, and she has assumed Claude would force her to pick one.

It doesn't, provided her parent organization is enrolled in centralized management. Two features fit her case. Multiple identity providers let the parent organization connect more than one identity provider (an SSO application in an identity service), each with its own single sign-on (SSO) and its own directory sync. Split domains let one email domain route sign-in through several of those identity providers.

Both features are in beta and are available for parent organizations enrolled in centralized management, on Enterprise plans and Claude Platform. Priya can connect Okta and Microsoft Entra side by side, and send one shared domain through both if she needs to.